Runtime environment constraints for Agent Skills vary across claude.ai, the Claude API and Claude Code, and authors should plan each Skill to work within those of its target. A Skill is a reusable package of instructions and optional resources for Claude. For the Claude API, that means no network and only pre-installed packages. For Claude Code, it means full network access and local package installs. For claude.ai, it means network access that depends on user or admin settings.